# Which credential can read an organization's IP allowlist?

The IP Allowlist API retrieves an organization's allowed address ranges through `GET /v1/organizations/ip_allowlist`. The right credential depends on the kind of organization, so settle that question first.

**Is the organization managed through a cloud provider?** If it is, the IP Allowlist API is not available to it. The API, which is in beta, serves Claude Enterprise and Claude Console organizations.

**Is it a Claude Enterprise organization?** Use an organization-level Admin API key. The key needs one of three scopes: `read:ip_allowlist`, `write:ip_allowlist` or `read:org_audit`. Any one of them is enough for the read, so a key that already holds `read:org_audit` or `write:ip_allowlist` can make the call without also having `read:ip_allowlist`.

**Is it a Claude Console organization?** Three kinds of credential work.

| Credential | Condition |
|---|---|
| Admin API key | Accepted |
| OAuth access token | Must have the `org:admin` scope |
| Personal key or service account key | Must not be scoped to a workspace, and its linked account must have the admin role |

For a personal or service account key, both conditions apply together. A key tied to a workspace does not qualify even if its account is an admin, and an unscoped key does not qualify if its account lacks the admin role.

**What does every caller need?** Whatever the credential, each request must carry the header `anthropic-beta: admin-ip-allowlist-2026-10-22`, and the organization must be enabled for this beta. If either is missing, the endpoint answers `404`.